Travellers who want to look for a hotel or a home, and compare the options without leaving Claude, can do so through a plugin in the Claude marketplace on claude.com. The plugin is named Booking.com. Its marketplace page has a button labelled "Add to Claude", and that button is how the plugin is added. Searching, comparing and finding a stay then take place directly in Claude.